**Voyage AI's `truncation` argument**

`truncation` is an optional boolean that decides whether Voyage AI shortens input texts to fit the embedding model's context length. Anthropic's Claude Cookbooks embeddings guide lists three behaviors. With `True`, over-length texts are truncated to fit before they are vectorized. With `False`, an error is raised if any text exceeds the context length. When the argument is left at its default of `None`, text that slightly exceeds the context window is truncated, and text that significantly exceeds it raises an error.